**Q: If I ask the GoHighLevel appointment plugin who has confirmed, it'll text everyone on my calendar straight away, won't it? That makes me nervous.**

No. The `confirm-visits` skill in the Appointment Booking for GoHighLevel plugin from MakeBox is described as narrower than that in two ways. It checks which coming GoHighLevel appointments are confirmed and reads what customers answered, and the short confirmation text goes only to the rest, meaning those whose appointments are not yet confirmed. It also sends that text only after approval, so you agree before the messages go out. Asking who confirmed is one of the requests that the skill's description says it is meant for.